Listing files or reading a file's metadata in the Claude Files API leaves no entry in the Compliance API audit trail, while three other operations do, provided the Compliance API is on and the request comes from a Developer API key, a CLI sign-in or the Claude Console:

| Request | Logged as |
| --- | --- |
| `POST /v1/files` | `platform_file_uploaded` |
| `GET /v1/files/{file_id}/content` | `platform_file_content_downloaded` |
| `DELETE /v1/files/{file_id}` | `platform_file_deleted` |

Nothing is captured while it is off. The log that holds these entries is the Activity Feed.